The cost spreadsheet for a DevOps incident-triage agent keeps coming in under the real bill. Its author counts the system prompt, the engineer's message and the log excerpts that tools return, yet input usage on the later steps of each investigation is higher than those items explain.

The missing line is earlier thinking. On the Claude API, an investigation that calls tools repeatedly is a single assistant turn spread over several requests. Thinking that Claude produced in earlier requests of that turn stays in the context on every model, and the later requests are billed for it as input tokens.

The spreadsheet should add prior thinking to each request's input. Stripping the blocks to save money has a price: dropping all of them makes Claude lose that reasoning even when no error appears, and dropping only some blocks of a run returns a 400 error.